A content manager has been told that an internal learning site for her writers will take several weeks and three teams, and she asks whether one person could realistically do it faster. In Anthropic's Q&A with HubSpot leaders, Tim B., Principal AI Technical Specialist at HubSpot, described building an internal AI enablement hub for HubSpot's blog team in Claude Cowork, which gives Claude access to local files and lets it complete tasks autonomously. The hub held walkthroughs, prompt frameworks and Loom tutorials. Tim B. summed it up as "One person, one session, three hours with rave feedback the same week," and said the quality was way better than it would have been without Cowork. In Tim B.'s experience, a multi-week project with multiple teams involved is now typically reduced to a few hours.